**In what order should I roll out `ant apply` automation on GitHub Actions for a project that has never been applied?**

Start on your own machine, and enable the workflow last:

1. From the repository root, run your first `ant apply` with the `ant` CLI and approve the plan. This creates the Claude API resources and writes `claude-lock.json`, the lockfile holding their IDs.
2. Commit `claude-lock.json`.
3. Turn on the workflow.

The order matters because of how the example workflow ends. Its last step uses `git diff` and `git commit -am`, and it commits changes only to a lockfile that Git already tracks. If CI performed the first apply, the new lockfile wouldn't reach your default branch, and the next run would create those resources again.